The Fitch Solutions plugin, as its Claude marketplace listing describes it, lets users run queries on Fitch content from inside their AI workflows. The listing names five kinds of information that can be queried this way: ratings, financials, key rating drivers, research, and deal insights. It closes its description with the phrase "Fitch intelligence, where you work."